**I assumed the Shortcut plugin for Claude has no delete tools at all, just tools for reading and adding. Is that so?**

That assumption is mistaken. The tool list on the Shortcut plugin's Claude marketplace page includes three deletion tools: `delete_epic`, `delete_iteration` and `delete_workspace_token`. Those are the only names in the list that start with `delete_`, and they refer to epics, iterations and workspace tokens. The listing also says that Claude works with your own Shortcut account and permissions, so what it can change is limited to what you can change yourself.